**Do cached tokens go into my input estimate?**

*In our busiest minute we send about 900,000 input tokens, and roughly 600,000 of them are read from the cache. I'm asking for higher limits on Claude Models on Google Cloud (Anthropic managed). Do I enter 900,000?*

Enter about 300,000. The **Input** field of the Request higher limits form in the Claude Console should exclude tokens read from the cache. For most models, those tokens don't count toward input-token limits, a behavior called cache-aware ITPM (input tokens per minute).

Measuring your busiest minute is the correct approach. Both **Input** and **Output** sit under **Peak tokens per minute**, and they ask for per-minute peaks, not daily totals. A rough estimate is acceptable.